**Reading Plugin versions in a child organization**

A parent organization's key can read a Plugin's versions in one of its child organizations, but only if the key has the `read:org_audit` or `read:compliance_org_data` scope and was created for all of the parent's linked organizations. The request identifies the child by UUID or by `org_`-prefixed ID, and that child is read in place of the key's own organization. The identifier goes in `organization_id`, a query parameter of List Plugin Versions in Anthropic's Plugins API for Claude Enterprise.